**Q: Hi! I learn best by reading a full project. Are there sample repos somewhere for building a desktop GUI on Zoom's Video SDK, ideally for both Windows and Linux?**

There are three. The Zoom plugin's "SDK Wrappers and GUI Integration" guide, in Anthropic's knowledge-work-plugins repository, points to sample repositories under the GitHub account tanchunsiong, one per platform and toolkit:

- For Windows C#, use `videosdk-windows-dotnet-desktop-framework-quickstart` at https://github.com/tanchunsiong/videosdk-windows-dotnet-desktop-framework-quickstart.
- For Linux with Qt, use `videosdk-linux-qt-quickstart` at https://github.com/tanchunsiong/videosdk-linux-qt-quickstart.
- For Linux with GTK, use `videosdk-linux-gtk-quickstart` at https://github.com/tanchunsiong/videosdk-linux-gtk-quickstart.

Windows therefore has one C# sample, and Linux has two, so the one you open there depends on whether you are building with Qt or GTK.